The `/sprint-planning` skill, from the product-management plugin in Anthropic's anthropics/knowledge-work-plugins repository, puts a Definition of Done in its sprint plan template. This is a checklist of conditions for calling work finished, and it has four items:

```markdown
### Definition of Done
- [ ] Code reviewed and merged
- [ ] Tests passing
- [ ] Documentation updated (if applicable)
- [ ] Product sign-off
```

Only the documentation item is conditional.